Marcus, an event planner on the Max plan, has old chats, tasks, and a scheduled task in Claude that were all set up with Claude Sonnet 4.6. He assumes everything moved to a newer model on its own and that he needn't check.

That assumption is only partly right. As of December 8, 2026, on the Free, Pro, Max, and Ultra plans, where Sonnet 4.6 was removed from the model selector, existing Sonnet 4.6 chats move to Claude Sonnet 5.5 or the user's default model as they are continued. However, not every chat, task, or scheduled task switches automatically. Anthropic therefore recommends choosing Sonnet 5.5 in each one, so Marcus should go through his items individually. He remains free to pick a different model at any time.